Style prompts, the instructions that set a product's voice, deserve a fresh evaluation on Claude Sonnet 5. As with any new model, its prose style in long-form writing might shift, so prompts tuned earlier should be checked against the new baseline. A product whose voice is warmer or more conversational can add an instruction like this one:

```text
Use a warm, collaborative tone. Acknowledge the user's framing before answering.
```